**Could someone show the finished sandbox-side config and upgrade command for gateway mode? Kubernetes, self-hosted Claude Managed Agents.**

This is the last step of installing the egress gateway, the proxy between sandboxes and the internet. Edit `cma-values.yaml`, keeping its other `egress` values:

```yaml
egress:
  mode: gateway
  gateway:
    serviceIP: 34.118.224.53   # the address that you chose
    serverService: cma-server
    serverEgressService: cma-server-egress
    apiServerCIDRs:
      - 203.0.113.10/32        # the cluster's API endpoint
```

Substitute your own values. `serviceIP` is the address you chose for the gateway, the two Service names come from `kubectl -n cma-server get svc`, and the API endpoint's addresses and port come from `kubectl get endpoints kubernetes -n default`. A port other than 443 also needs `egress.gateway.apiServerPort`, unless Amazon VPC CNI enforces network policy. Then upgrade:

```bash
helm upgrade cma kubernetes/chart --namespace cma -f cma-values.yaml --wait
```